**The manager-report skill in the Common Room plugin**

Anthropic's knowledge-work-plugins repository on GitHub includes a partner-built plugin for Common Room, which connects Claude to Common Room's MCP server. One of its skills, manager-report, is written for sales managers who want to know how their reps use the product. It covers a weekly or monthly snapshot of the team, preparation for a 1:1 meeting with a single rep, coaching flags, the plays the team worked, and trends over time. Any list that appears in a report can be turned into a segment, and admins who report across several teams can use the skill as well. Questions about pipeline, meetings or revenue tied to that activity belong to a different skill in the plugin, roi-attribution.

The numbers come from one tool, `commonroom_query_analytics`. It does the totaling on the server, so a single call returns a small table. The skill tells Claude never to page through individual action rows and count them itself.

Two rules govern how people appear in a report. The first is that Claude must not score, rank or compare named reps. Totals for the team are permitted, and so are raw counts for each rep, provided the reps are listed alphabetically and not sorted by a metric.

The second rule concerns coaching flags, which mark patterns such as inactivity, researching without sending, or a task backlog. The skill reserves them for 1:1 prep. Each flag has to name the number behind it, and a rep is measured only against their own earlier weeks, never against colleagues or the team. Claude is also told to state, a single time, that the flags are prompts for a conversation and not verdicts.